Lucía inherited a Rails application for a tutoring business and is listing its technical debt. The code calls three older Claude models, and she wants to know which ones are on their way out and when the SDK flagged them.

The Anthropic Ruby SDK marked these models as deprecated in two releases. Version 1.34.0, released on 2026-04-14, marked Claude Sonnet 4 and Claude Opus 4 as deprecated. Version 1.45.0, released on 2026-06-05, did the same for Claude Opus 4.1.

The installed version matters to her audit. An installation between 1.34.0 and 1.44.0 carries the marking for Sonnet 4 and Opus 4 but predates the one for Opus 4.1, and anything older than 1.34.0 predates both. Lucía should put all three models on her list whichever version the application runs.